**Q: Which model IDs work with workflow runs in Claude Managed Agents? Is it only the newest Opus?**

Support is wider than that. Workflow runs in the Claude Managed Agents beta support these twenty models:

- Fable: `claude-fable-5-2`, `claude-fable-5-1`, `claude-fable-5`
- Mythos: `claude-mythos-5-2`, `claude-mythos-5-1`, `claude-mythos-5`, `claude-mythos-preview`
- Opus: `claude-opus-5-6`, `claude-opus-5-5`, `claude-opus-5`, `claude-opus-4-8`, `claude-opus-4-7`, `claude-opus-4-6`, `claude-opus-4-5-20251101`
- Sonnet: `claude-sonnet-5-6`, `claude-sonnet-5-5`, `claude-sonnet-5`, `claude-sonnet-4-6`
- Haiku: `claude-haiku-5-5`, `claude-haiku-4-5-20251001`

Two of the IDs carry a date suffix, `claude-opus-4-5-20251101` and `claude-haiku-4-5-20251001`, so copy those exactly. A workflow run is the execution of a program that an agent writes to run many agents and combine their results.